**Q: Which tools can hookify's `/hookify` command use, and how does Claude learn the rule syntax?**

The command file, plugins/hookify/commands/hookify.md in anthropics/claude-plugins-official, lists seven allowed tools in its frontmatter (the YAML block at the top of the file):

```
allowed-tools: ["Read", "Write", "AskUserQuestion", "Task", "Grep", "TodoWrite", "Skill"]
```

For the syntax, the command's first instruction tells Claude to load the `hookify:writing-rules` skill with the Skill tool, so that it understands the rule file format and syntax. That instruction is marked "FIRST" and comes before the steps that gather behaviors and write rule files. Several of the other tools appear in those steps: Task launches the conversation analysis, AskUserQuestion presents findings, and Write creates the files.